A team tagging a backlog of old forum posts with Claude doesn't need each answer the moment it asks, and that patience cuts the bill: work that costs $40 at standard prices costs $20 at the 50% rate. In exchange, the requests run asynchronously, usually finishing within 1 hour and taking 24 hours at most. The Claude API feature that offers this trade is the Message Batches API, which accepts Messages API requests through `POST /v1/messages/batches`.